**Q: Being Admin of our Claude Console organization should be enough for me to claim our Team plan's API credits, shouldn't it?**

That covers only half of the requirement. The person claiming needs a qualifying role in two places at once:

- **In the Claude Console organization:** Admin or Billing. Your Admin role satisfies this.
- **On the Claude plan:** Primary Owner or Owner for a Team plan. For Max or Ultra, it has to be the subscriber.

If you aren't the Team plan's Primary Owner or an Owner, you can't claim the credits. Someone who has the right plan role but no Console organization yet can create one at platform.claude.com beforehand, or create it during the claim flow.